Priya maintains a booking website and the REST API behind it for a small travel company. Her lead asked her to find out which weaknesses an attacker could actually exploit, and she wanted a tool built for that question.

NightVision is described in its Claude plugin marketplace listing as a white-box-assisted DAST and API Discovery platform. DAST stands for Dynamic Application Security Testing. The platform finds exploitable vulnerabilities in web applications and in REST APIs, which covers both halves of what Priya looks after.

She can reach it through the NightVision plugin. After installing the NightVision CLI and authenticating with her API token, she can write a prompt such as "Set up a NightVision scan for my web app at https://myapp.com", with her own site's address in place of the example.